Settings > Claude is the place on an iOS device where permissions for Claude for iOS can be managed at any time. It lists all available permissions, such as Location, Calendar, and Reminders, and tapping one opens its access levels. The user can toggle between "While Using App" and "Ask next time" to change Claude's access, or choose "Never" to remove the permission. Health permissions are modified elsewhere, in Settings > Health > Data Access & Devices > Claude.